While planning next quarter's work, Sunita wonders whether to invest in labelling the content that her Model Context Protocol (MCP) server returns from tools and resources. She has seen such labels in the protocol but cannot tell whether they have a future, and she wants to know who decides.

These labels are content annotations, and the MCP roadmap assigns the topic, called primitive annotations, to the MCP Core Primitives Working Group. The group has to decide between two outcomes: either content annotations apply to tool results and resources, or they are deprecated if they turn out not to be useful. The group's charter of 2026-11-11 recorded the assignment without an outcome. Before committing her team's time, Sunita can raise her use case in the Discord channel `#core-primitives-wg` or at the group's weekly Working Session.